`AnthropicBedrockMantleClient` (C#) and `bedrock.NewMantleClient` (Go) create SDK clients for Claude in Amazon Bedrock, the `bedrock-mantle` endpoint. The C# class lives in `Anthropic.Bedrock` and sends requests with `client.Messages.Create`:

```csharp
using Anthropic.Bedrock;
using Anthropic.Models.Messages;

var client = new AnthropicBedrockMantleClient(new() { AwsRegion = "us-east-1" });

var message = await client.Messages.Create(new()
{
    Model = "anthropic.claude-opus-5-5",
    MaxTokens = 1024,
    Messages = [new UserMessageParam { Content = "Hello, Claude" }],
});
```

The Go function returns a client and an error, and requests then go through `client.Messages.New`:

```go
client, err := bedrock.NewMantleClient(
	context.Background(),
	bedrock.MantleClientConfig{AWSRegion: "us-east-1"},
)
```